Before anything is embedded or searched, the document has to be loaded and divided into manageable pieces. That is the first step of the RAG (retrieval-augmented generation) implementation in Claude Academy's "Building with the Claude API" course. The Python code opens report.md, reads it into `text`, and passes that text to the course's own helper, `chunk_by_section`, which produces one chunk per logical section.

```python
with open("./report.md", "r") as f:
    text = f.read()

chunks = chunk_by_section(text)
chunks[2]  # Test to see the table of contents
```